Priya runs the platform team at a logistics firm. She keeps finding engineers pasting reminders into prompts asking Claude not to open files with passwords, while the same engineers click through prompts for every test run. Claude Code managed settings, which the platform team deploys through mobile device management (MDM) or the admin console, handle both with permission rules:

```json
{
  "permissions": {
    "deny": [
      "Read(.env*)", "Read(./secrets/**)",
      "WebFetch", "Bash(curl *)", "Bash(wget *)"
    ],
    "allow": ["Bash(git *)", "Bash(make test)"]
  }
}
```

The `deny` list keeps Claude's file tools, and by default sandboxed commands, out of the project's `.env` files and `./secrets` folder. It also blocks the WebFetch tool and the usual `curl` and `wget` commands. The `allow` list lets `git` commands and `make test` run without asking. A WebFetch deny doesn't stop a shell command from reaching the network; the `sandbox` setting covers that.